Citations is an API feature that Anthropic announced on June 23, 2025. It lets Claude ground its answers in source documents: when Claude generates a response, it can give detailed references to the exact sentences and passages it drew on. Anthropic presented the feature as a way to get outputs that are more verifiable and more trustworthy. The announcement named the new Claude 3.5 Sonnet and Claude 3.5 Haiku as the models that supported it.